A newly created Claude Platform workspace that has no custom limits operates under limits matching those of its organization. To give that workspace less room, for example a testing environment that should stay small, you set workspace limits, meaning spend limits and rate limits for that one workspace. They are useful only for holding the workspace under the organization's level, since no workspace setting can push the organization's limits higher.